Getting a Claude Managed Agents session moving again after it hits its budget means acting on the budget itself: either change it or remove it, and the session resumes. Sending further messages is not the way out, because a session paused like this takes settle events only, unlike an ordinary `running` or `idle` session that queues events in order. The paused state is reported as `budget_reached`.